**A Go service and a Java service sharing one AWS credential setup**

A team with services in both Go and Java can authenticate each to Claude on Amazon Bedrock the same way, through the default AWS credential provider chain, with no keys written in the client setup. In Java, import `com.anthropic.bedrock.backends.BedrockBackend` and call `.backend(BedrockBackend.fromEnv())` on `AnthropicOkHttpClient.builder()`. In Go, import `github.com/anthropics/anthropic-sdk-go/bedrock` and hand `bedrock.WithLoadDefaultConfig(context.Background())` to `anthropic.NewClient`. If either service calls Claude Opus 4.6 or another model numbered 4.6 or lower, avoid upgrading to the latest SDK: its default API version, `2026-10-21`, is unsupported for those models on Bedrock.